**Fallback credit error: fields must be omitted**

```text
fallback_credit_token: {fields} must be omitted from the retry to redeem the token
```

This 400 `invalid_request_error` appears in Claude's fallback credit beta (`fallback-credit-2026-07-01`) when a retry redeems a refusal's token. It means that the refused request used settings that the fallback model doesn't accept. `{fields}` lists them. Remove those fields from the retry and resend it with the same token.